**Q: What rules does Anthropic give Claude against fabricating or overreading data?**

They appear as Data Integrity Requirements in the warehouse skill skeleton from Anthropic's June 3, 2026 article "How Anthropic enables self-service data analytics with Claude." The block has a NEVER line and an ALWAYS line. Claude is told never to make up data or columns, and never to make speculative assertions beyond what the data shows. It is told always to do three things: use safe division, flag limitations, and differentiate observations from interpretations. The skeleton illustrates that last distinction by wording. An observation takes the form "data shows X", while an interpretation takes the form "this suggests Y".